**Which listed thread is the main agent?**

*I listed the threads of a multiagent Claude Managed Agents session from Python and they all look alike to me. How do I skip the main one?*

Read `parent_thread_id`. In Claude Managed Agents (beta), that field is null on the primary thread and non-null on every child thread. In the Python SDK, null appears as `None`, so this expression returns the first child in the list:

```python
child_thread = next(
    thread
    for thread in client.beta.sessions.threads.list(session.id)
    if thread.parent_thread_id is not None
)
```

The distinction matters for live previews of response text. The session-level stream previews only the primary thread, so watching a subagent requires `child_thread.id` to open that thread's own stream.